A design lead wants an AI agent to work with her team's Zoom whiteboards, and she asks whether there is one general entry for agent tools or a separate one for whiteboards.

The `zoom-general` skill in the partner-built Zoom plugin for Claude notes that Zoom-hosted MCP access is evolving. It says Zoom's docs indicate a model in which Zoom exposes product-scoped MCP servers, each tied to one product, with Meetings, Team Chat and Whiteboard as examples. Inside the plugin, `zoom-mcp` serves as the parent MCP entry point, while Whiteboard-specific MCP requests are routed to `zoom-mcp/whiteboard`. Her request concerns Whiteboard alone, so it goes to `zoom-mcp/whiteboard`. A general question about agent tooling over Zoom data would start at `zoom-mcp`.